A freelance web developer juggles several client projects and wishes her coding assistant would remember what it learns along the way. She has also heard that a newer Opus model exists and wonders which release of her terminal tool first offered it.

Both questions lead to Claude Code 2.1.32. Claude Code is Anthropic's agentic coding tool that lives in the terminal, and version 2.1.32 made Claude Opus 4.6 available in it. The same release introduced automatic memory: from 2.1.32, Claude in Claude Code automatically records memories as it works and recalls them as it works. Because the recording and the recalling are both automatic, they happen during her ordinary work. If her installation is older than 2.1.32, it predates both the arrival of Opus 4.6 and this memory behavior.